After running a tool that Claude requested, an application using thinking sends back everything from the prior turn together with the tool's output. Trimming or editing Claude's reasoning at this point is a mistake: the entire thinking block tied to that tool request goes back unchanged, signature included. The new piece added to the Claude API request at this step is the `tool_result` block.